**Q: Retail example in commerce-agents: how do I enable code execution for the analysis delegate, and can it use a different model?**

Two environment variables control this in the retail example of Anthropic's anthropics/commerce-agents repository, and both are read in `retail/api/agent_config.py`.

`MERCHANT_ANALYSIS_CODE_EXECUTION` defaults to `0`. Set it to `1` and the hosted code execution tool is mounted in the retail analysis delegate:

```bash
MERCHANT_ANALYSIS_CODE_EXECUTION=1
```

For the model, use `MERCHANT_ANALYSIS_MODEL`, which sets the model that the retail analysis delegate runs on. It is unset by default, and in that case the delegate uses the main model. The API reads its variables at startup, so have both in place before you launch the retail demo.